**Design note: format and audience in MCP tool results**

Two questions can be asked about any tool result in the Model Context Protocol (MCP). Format asks how the data is encoded. Audience asks who the data is meant for. The MCP Core Primitives Working Group treats the entanglement of these questions as a problem to solve.

**Where they are entangled.** The result contract spreads format and audience across `content`, `structuredContent`, `outputSchema` and audience annotations. An implementer cannot settle the matter by reading more widely, because specifications, extensions and host documentation conflict on how results are handled. The group calls this the tool result shape problem.

**Why one field choice does not settle the destination.** Placing data in `content` or in `structuredContent` expresses a format and leaves open where the data goes. Consider one call with several consumers: the model, programmatic code, an MCP App view and the user. Each of them can need different data from that call. This is the tool result audience problem, and its aim is a result contract in which audience stays distinct from format.

**Direction of the shape work.** Two goals are in scope. The first is explicit result selection and routing that works independently of format. The second is return types that a client can discover before it generates code.

**A related open question.** The MCP roadmap also gives this group responsibility for primitive annotations. The decision to be made has two possible outcomes: content annotations apply to tool results and resources, or they are deprecated if they are not useful.